**Removing a session from the Postgres store**

Deleting a stored session from Postgres, subpath rows included, takes an explicit call in the Claude Agent SDK for Python: `delete_session_via_store()`. Invoking that SDK function is the only thing that triggers the adapter's deletion logic. The logic sits in the `delete()` method of `PostgresSessionStore`, the reference session store adapter, and it cascades from the session to the rows stored under its subpaths. Without that call, the adapter keeps the session's transcript rows.